Someone configuring Claude for Slack incident response may prefer answering questions to filling in setup cards one at a time. Claude Tag on-call, on the Team and Enterprise plans, supports an interview route: Claude poses questions about how the team handles incidents and uses the replies to configure the on-call. To start it, go to `claude.ai/oncall` and click the button labeled **Chat to set up on-call**.